# How to sideload a Claude Office add-in manifest

Sideloading means pointing Office at a local manifest file so that an admin can iterate on it without Admin Center deployment and the 24–72 hour cache wait that deployment involves. It applies to one user on one machine and doesn't touch tenant deployment. Anthropic's claude-for-msft-365-install plugin supplies a helper script for each operating system.

**1. Run the install script.** It reads the add-in's `<Id>` from the manifest and writes files (macOS) or the registry (Windows) directly, without using `office-addin-dev-settings`.

```bash
# macOS
./scripts/sideload-addin.sh ~/path/to/manifest.xml
```

```powershell
# Windows
.\scripts\sideload-addin.ps1 C:\path\to\manifest.xml
```

The install happens at once. There is no dry-run, because sideloading is additive and idempotent.

**2. Note the remove command.** On completion the script prints the precise command that undoes the install.

**3. Fully quit and reopen Excel, Word or PowerPoint.** Check Task Manager on Windows, or run `pkill -f "Microsoft Excel"` on macOS, before reopening. A backgrounded app won't re-read the registry or rescan the folder.

**4. Find the add-in.** It appears under Insert → My Add-ins. Windows also shows it on the Home tab / Shared Folder group. Pin it.

**5. Remove it when finished.** Removal is the exact inverse of the install and uses the `clear-addin-cache` scripts. Those scripts are destructive, so they dry-run by default and remove nothing until told to apply:

```bash
./scripts/clear-addin-cache.sh --id <GUID> --apply
```

```powershell
.\scripts\clear-addin-cache.ps1 -Id <GUID> -Apply
```